Among Claude Fable 5.2, Opus 5.6, Sonnet 5.6 and Haiku 5.5, one model lacks the "always on" marking for thinking, and that is Haiku 5.5. All four still use adaptive thinking, which leaves the amount of thinking to the model under the guidance of the effort parameter. Setting a thinking budget by hand was the approach on earlier Claude models. That mode uses `budget_tokens` and is called extended thinking.